**An example threshold for self-filtering code review**

A concrete reporting threshold spells out which findings Claude Sonnet 5 should include when it finds and filters bugs in a single pass. It takes the place of qualitative terms such as "important." One example:

```text
report any bugs that could cause incorrect behavior, a test failure, or a misleading result; only omit nits like pure style or naming preferences.
```

The wording lists three consequences that qualify a bug for reporting and limits omissions to nits.